**Which Claude platform needs AWS ranges in the firewall?**

API traffic that resolves to AWS IP address ranges, through a hostname of the form `aws-external-anthropic.{region}.api.aws` with the workspace's AWS region filled in, bypasses the inbound addresses Anthropic lists for the Claude API. On the same platform, some calls and the OpenTelemetry trace deliveries reaching your systems originate from addresses Anthropic doesn't list and that are subject to change. Both behaviors belong to Claude Platform on AWS.